`upstream_request_id` is a field that Claude Code 2.1.295 added to the `inference` audit event of the Claude apps gateway. It holds the request ID from the upstream provider, whether Amazon Bedrock, the Anthropic API or another upstream, and is meant for support cases. The same version added a `request-id` header to the gateway's successful inference responses, so that `request_id` in Claude Code telemetry matches the gateway's audit log.